Custom subagents should be built for what a particular codebase needs reviewed and analyzed; the eight templates offered as a starting catalog are only common patterns. Three of them are Code Review Agents (code-reviewer, security-reviewer and test-writer), three are Specialized Agents (api-documenter, performance-analyzer and ui-reviewer), and two are Utility Agents (dependency-updater and migration-helper). A subagent here means a specialized Claude instance with its own context window and tools. Both the advice and the catalog come from `subagent-templates.md` in the claude-automation-recommender skill of Anthropic's claude-code-setup plugin.